**Confirming procedure codes in a prior authorization request**

A payer reviewing a prior authorization request needs to know whether the billed procedure codes are real and still in use. Anthropic's Prior Authorization Review skill (anthropics/healthcare repository) answers this by having Claude call WebFetch once per CPT/HCPCS code on the URL pattern `https://www.cms.gov/medicare/physician-fee-schedule/search?Y=0&T=4&P=0&L={code}`, which searches the CMS Physician Fee Schedule. Validity, a brief description and an active, inactive or deprecated status are then kept for the assessment:

```python
code_details[code] = {
    "valid": result.is_valid,
    "description": result.description,
    "status": result.status
}
```

This check is Step 2b of the skill's Intake & Assessment subskill.